An `mcp_toolset` entry in an agent's tool list references one of that agent's MCP servers, and Claude Managed Agents won't let a session keep the entry while clearing the servers. A request that empties the server list but inherits such a toolset gets a 400 response. Session creation needs both edits together in the `agent_with_overrides` object: a `tools` value that lists every tool to keep and omits the MCP toolsets, along with a cleared `mcp_servers`.